# Troubleshooting: new spans and trace headers after upgrading the Anthropic Java SDK

**Symptom.** After a Java service moves to Anthropic Java SDK 2.72.0 or later, spans from the SDK show up beside the service's own traces, and outgoing requests carry trace context headers. Nobody changed the tracing code.

**Cause.** Version 2.72.0 (2026-10-14) added native support for OpenTelemetry tracing. When an application registers a global tracer provider, the SDK uses it to create spans, which are then exported along with everything else. The headers come from the global propagator.

**Fix, if the spans are unwanted.** Choose the method that matches how the client is created.

- On the client builder, add this call:

  ```java
  .openTelemetry(false)
  ```

- For a client built with `fromEnv()`, set the environment variable:

  ```
  ANTHROPIC_OPEN_TELEMETRY=false
  ```

**A similar name to keep apart.** The same 2.72.0 release added telemetry destinations to the Admin API, together with a telemetry destination test endpoint. Those were API additions, listed separately from the client's tracing support. The two switches above are the documented way to disable the SDK's tracing.

**Other changes near this version.** When comparing behavior before and after the upgrade, note that 2.72.0 also introduced a `followRedirects` request option and `execution_identity` on Managed Agents agents. Version 2.71.0 (2026-10-09) had added `options()`, which reads a client's configured options and is useful when inspecting how a client was set up. That release also let single-argument factories accept nested union values.